**How the Antwork audit is organized**

Antwork, a social-media plugin in the Claude marketplace, includes a skill called `antwork-audit`. The skill produces a full audit, health check or scorecard of a social-media presence managed through Antwork, and it covers areas such as engagement performance, voice consistency, posting cadence and content quality.

The analysis is divided among five agents: `antwork-cadence`, `antwork-content`, `antwork-growth`, `antwork-performance` and `antwork-voice-analyst`. Every one of them is a read-only analysis agent, and each owns a single dimension of the audit.

Two agents deal with timing and results. Cadence & Timing belongs to `antwork-cadence`, which examines posting frequency, gaps and clustering, the scheduling backlog, and whether posts hit the preferred posting times. Performance belongs to `antwork-performance`, an agent invoked by the `antwork-audit` skill. It looks at engagement totals, trends over time, top and bottom posts, and which platforms convert.

Another pair concerns the writing. The `antwork-content` agent owns Content Quality: hook strength, presence of a CTA (call to action), hashtag use, fit within character limits, and AI "tells" in the actual copy. The `antwork-voice-analyst` agent owns Voice Consistency, which includes whether each account's posts read as one recognizable author.

The remaining agent, `antwork-growth`, takes the widest view. Its dimension is Platform Coverage & Growth, and it covers which platforms are connected and healthy, which high-value channels are missing, campaign usage and repurposing.